Review cases, summaries, notices and responses in an Enterprise Frontier Safeguards (EFS) S3 bucket for Claude expire on a timer even when the review is incomplete. For that reason the lifetime should exceed the case response time, which Anthropic can tell you, by 8 days or more. The clock runs from each file's write or replacement, and shortening it can expire files that are already in the bucket. Summaries expire sooner if `transcripts_expiry_days` is shorter. Any whole number from 1 to 9999 works, with 2555 days (about 7 years) as the default of the Terraform variable `review_expiry_days`.